**Skipping unrelated files in an `Edit|Write` hook**

Claude Code runs a hook on each action that matches it, so an `Edit|Write` hook fires for edits that have nothing to do with its policy. To keep it fast and scoped, the script can compare the edited path with a pattern and leave with exit code 0 when there is no match. Starting the pattern with `*/` covers both the repo and any worktree. In bash the tool for this is a `case` statement, shown here with the endpoint pattern from Claude Academy's example and the path in `$file`:

```bash
case "$file" in */claims-api/routes/*.py) ;; *) exit 0 ;; esac
```